**How to complete the "Assignment Architecture" exercise**

"Assignment Architecture" is the exercise in the Claude Academy lesson "Designing assignments for AI Fluency," part of the Teaching AI Fluency course. It takes an estimated 10 minutes and helps an educator create a comprehensive assignment that both develops and assesses AI Fluency. The work is done in conversation with an AI, and it continues your earlier conversation about assessment design instead of starting a new one.

**Part 1: Connect to your rubric**

1. Bring up the rubric you created earlier and note the competencies it emphasizes.
2. Discuss with the AI what type of assignment or component would best allow students to demonstrate those competencies.
3. Consider whether to focus on outcome, process, reflection, or a combination.
4. Explore how the assignment fits into the broader structure of your course.

**Part 2: Select the components**

5. Review the available assignment components with the AI.
6. Pick 2-3 components that work together coherently for your purposes.
7. Adapt them until they feel natural in the context of your course.
8. Check the workload. It has to be manageable for your students and also for you.
9. Work with the AI on authenticity, the course's term for assignments that mirror real-world AI collaboration. Confirm that the task reflects how AI collaboration happens in your field, and build in genuine problems where partnering with AI adds value.

After the exercise, the lesson poses two reflection questions: what challenges you anticipate in implementing these assessments, and how you will communicate the value of process and reflection to students.